**Q: We flipped `setup.skip` to `true` after deploying our Claude Enterprise MCP tunnel with Helm. Will that get in the way of replacing the CA that setup made?**

Yes, correct it before you begin. Replacing a setup-created certificate authority (CA) on Helm requires three things in `values.yaml`, or in the Application if you use Argo CD:

- `tunnel.domain` is set.
- `certificates` contains only `setupTokenSecret`, which names the `tunnel-setup` Secret.
- `setup.skip` isn't `true`.

Docker Compose installs have an equivalent check: the `setup` service and `.env` must match the reference deployment. The permitted differences are your own values, any forward proxy lines, and any `COMPOSE_PROJECT_NAME` line.